# Code review: a Slack event server built on MCP SEP-3415

The change under review follows the example Python server SDK in the non-normative guidance of SEP-3415, the MCP Events extension (created 2026-10-05).

```python
server = MCPServer(
    poll_subscription_ttl=timedelta(minutes=5),
)

@server.on_subscribe("slack.message")
async def on_subscribe(context, arguments, subscription_id):
    await slack.join_channel(arguments["channel"])

@server.on_unsubscribe("slack.message")
async def on_unsubscribe(context, arguments, subscription_id):
    await slack.leave_channel(arguments["channel"])
```

**Hook structure: approved.** One async hook creates the upstream listener and one removes it, each taking `context`, `arguments` and `subscription_id`. No branching on delivery mode is needed, since the SDK invokes both hooks for poll, push and webhook subscriptions alike.

**Idempotence: please confirm.** The SDK tracks poll subscriptions as leases that each poll renews. Its lease table is soft state that is never persisted and is not part of the protocol. After a restart, the next poll fires `on_subscribe` again for a channel that was already joined, which is intended, as the listener has to be set up again. The hook SHOULD be idempotent, so verify that a repeated `slack.join_channel` call is harmless.

**Subscription limit: check the order.** A server SHOULD enforce its subscription limit, reported as `ResourceExhausted`, before `on_subscribe` is invoked. With the order reversed, a rejected subscription would already have joined a Slack channel.

**Lease window: compare with the poll interval.** `poll_subscription_ttl` sets how long a poll lease lasts without renewal, here five minutes. The window SHOULD default to a small multiple of the server's typical `nextPollMs`, so that a well-behaved client never lapses between polls. Confirm that five minutes fits this server's typical value.